# Troubleshooting: Claude Code starts in classic although `tui` is set to fullscreen

**Symptom.** You saved the `tui` setting with `/tui fullscreen`, but the Claude Code CLI opens in the classic renderer instead of fullscreen rendering (research preview).

**Cause 1: an earlier fullscreen start failed.** After a failed fullscreen start, Claude Code turns fullscreen off on that machine. It stops honoring the `tui` setting but still honors the `CLAUDE_CODE_NO_FLICKER` environment variable.

**Cause 2: your connection type.** Claude Code picks classic in iTerm2's `tmux -CC` integration mode and when you reach Claude Code running on Windows over SSH. That rule is checked before the saved setting.

**Way around causes 1 and 2.** Set the variable before starting, because it is evaluated ahead of both rules:

```bash
CLAUDE_CODE_NO_FLICKER=1 claude
```

Setting the variable in your shell doesn't lock you in. `/tui default` still switches to the classic renderer.

**Cause 3: an environment variable forces classic.** Look for `CLAUDE_CODE_DISABLE_ALTERNATE_SCREEN=1` or `CLAUDE_CODE_NO_FLICKER=0`. Either one wins over the setting, and the first also wins over `CLAUDE_CODE_NO_FLICKER=1`.

**Cause 4: screen reader mode.** This is intended behavior. In screen reader mode Claude Code always uses the classic renderer, and the single exception is an attached background session, which still renders fullscreen. Typing `/tui fullscreen` in any other screen reader session gets you an explanation rather than a switch, and the saved `tui` setting is left as it was.